API version `2026-10-21` is the latest version of the Claude API. It is available on these platforms:

* the Claude API
* Claude Platform on AWS
* Claude Models on Google Cloud (Anthropic managed)
* Claude Models on Google Cloud (Google managed)
* Microsoft Foundry

Amazon Bedrock also offers it, but only for Claude 4.7 and later models.